**Why a Claude API response can be empty with no error**

A developer sends a request to a model such as `claude-opus-5-6`, gets status 200, and finds nothing in the `content` array. Error handling never fired, because a declined request counts as a normal response in the Claude API. An empty array is what a refusal looks like when it comes ahead of any output. The field that reveals this is `stop_reason`, and the value to look for is `refusal`. Checking for that value before touching `content` lets the application recognize the declined request and handle it.